# How to add an ecosystem test project to the Anthropic TypeScript SDK

Ecosystem test projects are small projects in the anthropics/anthropic-sdk-typescript repository into which a packed build of `@anthropic-ai/sdk` is installed and tested.

1. **Create `ecosystem-tests/<name>/project.json`.** The runner picks up any directory containing this file. Fill in `description` (what the project covers), `steps` (commands written as argv arrays, run in order after install), `packageManager` (`npm`, `pnpm`, `yarn` or `bun`, which determines the install command) and `requires` (binaries needed on `PATH`). The fields `minNodeVersion`, `perNodeVersion` and `knownFailure` are optional.

2. **Write `package.json` and the lockfile.** Give every dependency an exact version and commit the lockfile. Leave `@anthropic-ai/sdk` out of `package.json`. The runner performs a frozen install from the lockfile and adds `../.pack/anthropic-ai-sdk.tgz` afterwards, which keeps an earlier SDK build from being pinned in the lockfile.

3. **Import the shared cases.** The SDK calls common to all projects come from `./shared/cases`. During a run, the runner copies the `shared/` directory into the project's temp copy as `./shared/`.

4. **Configure TypeScript.** Add the project's `shared` directory to the tsconfig `include`, so that `shared/type-tests.ts`, the file of type checks every project compiles, is checked too. Type-check with `skipLibCheck: false`, which brings the SDK's published types into the check.

5. **Prepare for local editing.** Inside project directories `shared/` is git-ignored. To work on the project in place, copy or symlink `shared/` into the project directory yourself.